Lena volunteered to help her frontend team pick up Claude Code, and on Monday morning she has no idea what to do first or how to tell whether it is working.

The Claude Code champion kit from Anthropic includes a loose thirty-day playbook that she can adjust freely. In Week 1, Lena creates the team channel, pins the Quickstart and posts two or three of her own examples with the prompts included. It is working if a few colleagues react or reply and at least one question appears. In Week 2, she starts the weekly show-and-tell thread, answers every question publicly and shares one custom skill or a snippet of `CLAUDE.md`, the file that holds a team's conventions and test commands. The signal for Week 2 is that someone besides Lena posts an example.